`replayed = previous_id is not None` distinguishes two cases that look alike on the wire. With hand-sent message threads (a Claude Messages API beta that stores a conversation for a short time), a first turn and a replay, which rebuilds a thread that couldn't be continued, send the same request:

```python
reply = client.beta.messages.create(
    model="claude-opus-5-6", max_tokens=16000, cache_control={"type": "ephemeral"},
    system=SYSTEM,
    messages=history + new_messages,
    thread={"type": "create"},
    betas=["message-threads-2026-08-12"],
)
replayed = previous_id is not None
```

A saved response id at this point in the Python code means a replay. Any successful continue request resets `replayed` to `False`.